**Why did Claude revert to the old design on my new computer?**

I've had the new look for a while. Today I signed in on a new machine and got the old layout. A shared artifact link from a friend looked old too. Did I lose access?

**Answer:** Probably not, since both are known behaviors of the new look, which is in beta for Claude on the web and Claude Desktop. The old look may appear the first time Claude loads after you sign in, or when you use a new device. Reload the page, then open a new chat. The link is a separate case: shared artifact links open with the old look.